An engineering manager keeps a spreadsheet of every third-party library in her company's Mac app, with columns for license and copyright holder. A developer has just added the Swift package that lets the app call Claude through Apple's `LanguageModelSession`, and those two cells are still blank.

That package is Claude for Foundation Models, imported as `ClaudeForFoundationModels` and hosted at `https://github.com/anthropics/ClaudeForFoundationModels.git`. It is licensed under Apache 2.0, and its copyright notice reads "Copyright 2026 Anthropic PBC". She can enter Apache 2.0 as the license and Anthropic PBC, 2026, as the copyright holder. If her sheet has a notes column, two more details belong there. The package is a beta that targets the server-side language model API introduced in Apple's OS 27 betas, so its APIs may change before general availability. It is also provided as is, with best-effort maintenance.